Reports from an insurance-claims summarizer sometimes take minutes, and its developer has started wrapping timers around each command that the agent runs on her servers. She would rather see that timing in the OpenTelemetry backend her team already uses.

Her agent runs on Claude Managed Agents (beta) with a self-hosted sandbox, so tools execute on her infrastructure. The API emits no tool spans for those tools. They come from the SDK environment worker, available in Python, TypeScript and Go, which emits them inside its own process. Each work item, one claimed unit of session work, gets a single `anthropic.environment.work` span, and the tool spans sit beneath it.

Two conditions must hold before anything appears. A tracer provider has to be registered in the worker's process itself, and the sandbox must be able to reach the tracing backend over the network.